`claude_gen_file_id` is the single path parameter of the Compliance API endpoint `GET /v1/compliance/apps/chats/generated-files/{claude_gen_file_id}/content` in the Claude API. Its type is string, and it holds the generated-file id, which identifies a file the assistant created via tool use in a Claude chat. An example value is `claude_gen_file_abc123`. The endpoint downloads the binary content of the file that this id names.